The Usage and Cost Analytics API gives a Claude Platform organization a measured profile that directly answers four questions. It shows the real prompt cache hit rate, read as `cache_read_input_tokens` against uncached input. It shows how much traffic already uses the batch tier, the balance between input and output, and where spend concentrates by model, API key and workspace. Claude Enterprise organizations lack the key, workspace and batch-share reads.